**A teammate says she never did the thing that the Compliance API Activity Feed lists under her `user_id`. Could she be right?**

She could be. The actor type `user_actor` shows up in the Activity Feed when a signed-in claude.ai or Claude Console user takes an action, and it carries `email_address`, `user_id`, `ip_address` and `user_agent`. It has a second origin, though: a process that Anthropic runs on a user's behalf can be recorded as `user_actor` for that user instead of as `system_actor`, the type for automated background processing by Anthropic systems. A `user_actor` entry with her details therefore doesn't prove by itself that she acted.